**The Ad Library by Markifact plugin shows a "Verified" label. Does that mean Anthropic confirmed who the developer is? And where is it filed in the marketplace?**

Yes, that is what the label means. Verified is a developer tier in the Claude marketplace, and Verified plugins come from developers whose identity Anthropic has verified. Ad Library by Markifact carries that tier, so Markifact, the company that makes it, is a developer whose identity Anthropic has checked. The tier's stated meaning concerns the developer's identity. As for where to find it, the plugin, which searches the Meta Ad Library and other ad libraries from Claude, appears under two categories: Marketing and Websites.